Two conditions together call for a change of tactic while improving a Claude-powered app against a fixed eval. First, categorizing the failures reveals about a dozen dimensions, none contributing more than two failures. Second, the artifact under tuning does not cover any of those dimensions. The fitting response is to write a minimal piece of coverage for every one of them in parallel and apply the whole set in one go. Eval hill-climbing calls this one-shot round a breadth pass.